The MCP Enterprise Interest Group, which identifies and documents the requirements gaps that enterprises meet when deploying the Model Context Protocol in production, had its initial charter filed on 2026-04-13. The charter sets out the group's mission, scope, related groups, leadership, membership, operations and planned discussion outputs.